# Questions about switching a live chat from Claude Opus 4.8 to Claude Fable 5.2

**Our Messages API requests never set `thinking`. Does anything change?**
Yes. Claude Opus 4.8 leaves thinking off unless a request asks for it. Claude Fable 5.2 applies adaptive thinking, where the model determines when and how much to think, even when the field is absent. Those thinking tokens are billed as output tokens, and they share the `max_tokens` limit with the visible reply. Reconsider that limit, and lower `effort` on routes that need less thinking.

**Why can `content[0].text` stop giving us the answer?**
A Claude Fable 5.2 response can place `thinking` blocks ahead of `text` blocks, so the first block may not be the reply. Filter on `type`, as in this Python line:

```python
reply = "".join(b.text for b in response.content if b.type == "text")
```

**Can we strip empty `thinking` blocks before returning tool results?**
No. In a tool-use loop, every `thinking` block goes back unmodified alongside the tool results, and that includes the empty ones.

**Some users are mid-conversation, and their Claude Opus 4.8 turns contain thinking. Is it lost?**
It is kept. Claude Fable 5.2 reads thinking blocks written during earlier Claude Opus 4.8 turns, so a conversation moved onto `claude-fable-5-2` carries that reasoning forward.

**How do we show users what the model is thinking?**
Set `thinking.display` to `"summarized"` to receive readable summaries. Whatever code parses the `thinking` field should handle its contents as display text only.